An electrician looks at his Zoho Books accounts on the last day of the month and sees a sizeable sum under `Undeposited Funds`. He is tempted to count it with the money he can spend. The Zoho Books reference of the month-end-prep skill, part of Anthropic's Small Business plugin, treats it differently. `Undeposited Funds` shows up in the results of `list_bank_accounts`, but it is a cash account, not a bank. A large balance there at month end means customers have paid and those payments have not yet been deposited. The skill tells Claude to name that balance as an open item in the close and not to report it as cash on hand.